Anyone looking for a closed matter's files will find them under `matters/_archived/<slug>/`, while a matter that is still open lives under `matters/<slug>/`, with the slug being the matter's short name. Both paths are relative to the folder `~/.claude/plugins/config/claude-for-legal/regulatory-legal/`. That folder also holds the practice-level profile, whose full path is `~/.claude/plugins/config/claude-for-legal/regulatory-legal/CLAUDE.md`. This is the storage layout that the `matter-workspace` skill defines for the regulatory-legal plugin in Anthropic's claude-for-legal repository on GitHub.